# Questions to settle before your Claude Pro, Max, or Ultra plan ends

**How late can I cancel without paying for another period?**
Cancel at least 24 hours before your next billing date. This applies whether you signed up on the web, in Claude Desktop, in Claude for iOS, or in Claude for Android.

**I still have unused limit resets. Will they be there if I come back?**
They may not be. Anthropic can't guarantee that unused limit resets will be available if you resubscribe, so use them before your plan ends.

**Can I open Personal Finance once the plan is over?**
No. Personal Finance in Claude becomes unavailable to open after your paid plan ends.

**Do my linked banks disconnect when the plan ends?**
They don't. Banks linked in Personal Finance stay linked until you unlink them yourself. If you don't intend to come back, unlink them before the plan ends, while you can still open Personal Finance.

**I subscribed in Claude for Android. Which taps cancel the plan?**
Start from the side menu and tap the gear at the bottom, which may show as your initials or photo. Choose "Billing," then "Manage subscriptions." Google Play shows the remaining prompts, and following them cancels the subscription.